**Q: Finance wants to charge teams back using `estimated_overage_spend`. That's what each project was billed in dollars, right?**

No on both counts. In the response of Get Project Usage (`GET /v1/organizations/analytics/projects`, Claude API beta, Claude Enterprise plan, `read:analytics` key), it's an estimate, not a billing number. It's also a decimal string in the minor unit of `currency`, meaning cents for USD.

The value is an allocation. Each member's daily post-discount, pre-credit metered overage spend, on each product the sessions billed under, is spread across that member's projects in proportion to the list price of the requests their sessions made in each. Usage outside a project isn't represented. Date-range rollup mode (`starting_date`) returns the window's sum. The field is null when spend reporting isn't enabled for the organization or spend data is temporarily unavailable.